**The request says one model; did that model reply?**

The model named in an eval's request records only what was asked for. A capacity reroute or a provider fallback can put a different model behind the answer. An attempt like that should fail loudly, with the sole exception of an alias resolving to its snapshot in the documented way. To detect it, inspect a smoke case by hand, then enforce the comparison on all calls. The value to compare is the `model` field of the Claude API response.